An operations manager at a logistics firm pays for Claude on a Team plan and keeps a personal Max subscription at home. He wanted to know which of the two would let people type PINs and API keys somewhere other than the chat while Claude works in a browser.

The Claude changelog entry of Dec 18, 2026 said that entering PINs and API keys in the secure form was rolling out on Pro, Max, and Ultra plans, and on eligible Team and Enterprise plans. His Max plan was on that list outright, while his company's Team plan was covered only if eligible.

One more limit affects the office. The secure form works with the built-in browser in Claude Cowork, Claude in Chrome, and the cloud browser, but Team and Enterprise plans don't include the cloud browser. That leaves the other two browsers for his staff.